**The launch-review skill's reason for gating clearances**

The launch-review skill, in the product-legal plugin of Anthropic's claude-for-legal GitHub repository, gives a reason for stopping non-lawyers before a launch is cleared. The message it has Claude show reads: "Clearing a launch is a legal act — once the product ships, the company is committed to the legal posture documented here." The same message then asks whether the user has reviewed the launch with an attorney.